**`POST /v1/oauth/token`: the hop the Anthropic SDK performs**

`POST /v1/oauth/token` exchanges a Microsoft Entra access token for an Anthropic access token. On Azure Kubernetes Service (AKS) with Entra Workload Identity, it is the second of two hops, and the Anthropic SDK makes this call and runs the refresh loop once it is given `identity_token_provider` (the Python name). The first hop stays with the workload: its own code, or the Azure Identity client library, redeems the Kubernetes-projected token stored at the path in `AZURE_FEDERATED_TOKEN_FILE` for the Entra access token.